A quote that carries no caveat about its date reads as though the date was checked, which misleads an estimator about to commit to a customer. So when there is no planning or schedule export to read, the quote should still state a lead time but say explicitly that it was not checked against current shop load and needs confirming with scheduling before release. The `quote-build` skill of Anthropic's Claude for Manufacturing plugin sets this rule for Claude and forbids a silent omission.